**What the 12% to 7% drop measures**

A 7% miss rate, down from 12%, is a result on purpose-built attacks and not an estimate for real traffic, according to Anthropic. The attacks were synthetic, were constructed to find where the classifier fails, and exceeded in malice anything Claude would do unprompted. The decline followed Anthropic's hardening work and was computed over a shared attack set and a held-out attack set together. Both sets came from Apollo Research, which was red-teaming the tool-call classifier used by auto mode in Claude Code.